**`sandbox_egress_restricted` (Create Federation Issuer, Claude API)**

`sandbox_egress_restricted` is the only endpoint-specific error code of Create Federation Issuer, the Claude API call at `POST /v1/organizations/federation_issuers`. That endpoint registers an OIDC issuer that Anthropic will trust for workload identity federation in an organization. When this error occurs, the HTTP status is 403, and the code itself is carried in the response body under `error.details.error_code`. The endpoint can return the Claude API's general HTTP errors as well.